Helpers in the Zoom Video SDK for Linux control only your own streams, as the `video-sdk/linux` skill of the Zoom plugin in Anthropic's knowledge-work-plugins repository points out. The video helper is an example: the call below starts your own camera and does not display anyone else. Seeing other participants takes a different step, which is subscribing to their VideoPipe.

```cpp
videoHelper->startVideo()
```